Clearer reasoning and a simpler debugging process for developers were the reasons Anthropic gave on May 30, 2024 for a change to one model's output. During the beta of tool use, the feature linking Claude to external tools and APIs, many developers had built sophisticated user-facing assistants on that model. The model was the Claude 3 family's Opus, and the change was the inclusion of `<thinking>` tags in its outputs.